**Async tools: two results in place of one long silence**

Async tools split a slow tool call on the Claude API into a quick answer and a later one. The application first sends a running result, which tells Claude that the work has started, and sends the tool's actual result once it is ready. This keeps an agent from going silent for the whole time the tool works. The feature is meant for custom tools that take minutes and needs a model that supports async tools. Some other features have limits with async tools or aren't available.